**Q: My understanding is that Claude Code's auto mode sits somewhere between approving everything by hand and skipping permissions altogether. Is that the idea?**

That matches how Anthropic describes it. Anthropic calls auto mode a "middle path." On one side are Claude Code's default permissions, where every file write and bash command asks for approval. On the other is the `--dangerously-skip-permissions` flag, which bypasses permission checks. Auto mode lets you run longer tasks with fewer interruptions while introducing less risk than skipping all permissions. Anthropic presents it as a safer long-running alternative to `--dangerously-skip-permissions`. The claims are comparative: fewer interruptions and less risk, which is different from having none of either.